A freelance developer hands a ticket to his coding agent. Twenty seconds later it is marked finished, and no code has been written.

He is running Anthropic's archived riv2025-long-horizon-coding-agent-demo. Its LEARNINGS.md gives a debugging order for a session that exits in under 30 seconds with the `agent-complete` label and no commits:

1. Confirm that `AWS_REGION` is correct in the runtime env by running `make get-runtime`.
2. Confirm that the GitHub token exists in Secrets Manager in the correct region.
3. Confirm that `PROJECT_ROOT=/app` is set so that prompts can be found.
4. Look for a stale `agent_state.json` on EFS, the storage that persists across container restarts, and delete it manually if needed.
5. Check the CloudWatch log group `/aws/bedrock-agentcore/runtimes/<RUNTIME_ID>-DEFAULT`.

LEARNINGS.md records that missing prompts and a stale state file each ended sessions in about 7 seconds. It also notes that `make reset` does not clear EFS.